**Letter to a new teammate: how our service tags Claude requests by customer**

Welcome aboard. Before you touch the request code, here is how we handle user profiles, the records that let Anthropic distinguish one end customer's Claude API traffic from another's.

Profiles are created in the onboarding flow and nowhere else. For a company that buys API access from us, the Anthropic Python SDK call is:

```python
profile = client.user_profiles.create(
    access_type="passthrough",
    external_user_details={"reference_id": "cust-8f2a1c", "country": "US"},
)
```

A customer who just uses our product gets an `application` profile, so `access_type` is omitted. We save `profile.id` on the customer record. Your service should read it there and never create a profile for itself.

Sending happens in one client wrapper. It looks up the signed-in customer's ID in our own records and passes it on:

```python
message = client.messages.create(
    model="claude-opus-5-6",
    max_tokens=1024,
    messages=[{"role": "user", "content": "Hello, Claude"}],
    user_profile_id=profile_id,
)
```

The SDK turns that argument into the `anthropic-user-profile-id` header. Please never fill `profile_id` from something the customer's client submits, since that would let one customer act under another's profile.

If you work outside Python, the names are `UserProfileID` for Go and C#, `userProfileID` for PHP, `.userProfileId()` for Java and `--user-profile-id` for the `ant` CLI.

Token counting calls and Message Batches carry the same header. A batch's header covers everything inside it, so we build one batch per end customer and never combine customers.